For a board meeting, a subscription business's marketing lead wants sign-ups grouped by month and dates printed in year-month-day form. A colleague's Snowflake query does this, but the lead's data lives in BigQuery. The dialect reference in the sql-queries skill, part of Anthropic's Data Analyst plugin, explains what has to change. Truncating a date means cutting it back to the start of a period. PostgreSQL, Snowflake and Redshift pass a quoted unit first, while BigQuery puts the column first and leaves the unit unquoted. Formatting differs too: PostgreSQL and Snowflake use `TO_CHAR`, and BigQuery uses `FORMAT_DATE` or `FORMAT_TIMESTAMP` with a percent-style pattern.

```sql
-- PostgreSQL, Snowflake, Redshift
DATE_TRUNC('month', created_at)
-- PostgreSQL, Snowflake
TO_CHAR(created_at, 'YYYY-MM-DD')

-- BigQuery
DATE_TRUNC(created_at, MONTH)
TIMESTAMP_TRUNC(created_at, HOUR)
FORMAT_DATE('%Y-%m-%d', date_column)
FORMAT_TIMESTAMP('%Y-%m-%d %H:%M:%S', ts_column)
```